**Q: We run Claude Desktop on third-party (3P), and I'm about to turn on session retention. My understanding is that it only hides old sessions from view and the files stay on the laptop. Is that right?**

No, the deletion is permanent and includes files. Session retention in Claude Desktop on third-party (3P), announced in Anthropic's changelog on Sep 10, 2026, automatically deletes idle sessions from people's devices once they pass a number of days that the admin chooses. It applies to three kinds of session: chat, Cowork and Code. The files that the app stored for those sessions are permanently deleted along with them, so pick the number of days with that in mind.